The maintainer of an open-source commit-message generator lets users point the tool at whichever Claude provider they have. Bug reports about slow responses arrive from all of them, and she doesn't want to write separate diagnostics for each provider. The tool sends only Messages API requests.

OpenTelemetry tracing covers that whole range. For the Messages API, it is available on all seven supported platforms, on all models: the Claude API, Claude Platform on AWS, Claude Models on Google Cloud (Anthropic managed), Amazon Bedrock, Amazon Bedrock (bedrock-runtime), Claude Models on Google Cloud (Google managed), and Microsoft Foundry. OpenTelemetry is a vendor-neutral standard that most observability platforms support. It records a request as a trace made of steps called spans, and each user can view those traces in the observability platform they already have.